`plugin_installation_preference_updated` is the compliance activity that records an org admin changing the installation preference for a plugin. It is returned by `GET /v1/compliance/activities` in Anthropic's Compliance API. Its `marketplace_id` and `plugin_name` fields are non-optional strings. The activity should not be confused with `claude_plugin_enabled` and `claude_plugin_disabled`, which record a user enabling or disabling a plugin for their own account.